**`/rewind` does not delete messages in Claude Code**

`/rewind` moves a Claude Code conversation back to an earlier point, but it does not erase the stored record of what came later. The messages you rewound past remain in the session's transcript until the retention sweep, Claude Code's age-based cleanup, deletes that transcript. Your own prompts also remain in your prompt history. Deleting a project's transcripts and prompt history takes a separate shell command, `claude purge`.